The Zscaler plugin for Claude covers six products of the Zscaler cloud security platform. ZPA handles private access, ZIA handles internet access, and ZDX covers digital experience. ZCC is the client connector, EASM deals with the attack surface, and Z-Insights provides analytics. The plugin appears in the Claude marketplace at claude.com/marketplace/plugins/zscaler.